The gold recommended play, the reference answer for account A-2201 in the account-intelligence breakout of Anthropic's Agent SDK workshop, treats the case as a champion transition and not a standard renewal. It calls for an introduction to David Oyelaran's replacement as soon as one is named, with the value story ready: usage data, feedback from the December quarterly business review and the "essential" quote. It also deepens the relationship with day-to-day owner Sarah Vance and, if possible, moves the renewal conversation earlier so David can give a warm handoff.